**Familiar label, unverified text**

A page-fetching tool finishes minutes after Claude called it, and its output opens with the same job number that the application announced when the work started. The text deserves no more confidence for that, and it should be handled as untrusted because it is still tool output. This holds for every delayed `tool_result` block sent through async tools on the Claude API, which are known as late results.